**Is scaling to zero replicas enough to take the servers down for a restore?**

*Self-hosted Claude Managed Agents on Kubernetes. I'd like to be sure no server pod is left when I rename the databases.*

Follow the scale command with a wait for the pods to be deleted:

```bash
kubectl -n cma-server scale deployment/$server --replicas=0
kubectl -n cma-server wait --for=delete pod -l anthropic.com/role=server --timeout=90s
```

The wait selects pods labeled `anthropic.com/role=server` and allows 90 seconds. `$server` is the name of the server Deployment, which you set beforehand:

```bash
server=$(kubectl -n cma-server get deployment -l anthropic.com/role=server -o jsonpath='{.items[*].metadata.name}')
```

Run these after the dispatcher and sandbox pods in each environment are stopped. If Argo CD or a similar tool manages the deployment, its automated sync must be off, or it can restart the servers.